`agent.thread_message_received` and the `system` on a thread's `agent` are the two records of what a dynamic workflow handed to a thread in Claude Managed Agents (beta). The workflow is the agent-written plan for a run, and a thread is a context-isolated event stream in which one agent works. The event holds the thread's first input and appears on that thread's own stream. The `system` value shows the workflow's prompt, but only when the workflow defined the agent. For any other agent, the first input is the record to read.